Thinking spend on Claude Platform, the cost of tokens Claude uses to reason before answering, has five controls. A lower effort level makes Claude think less. Prompt caching bills earlier turns at the cache read rate. Thinking block clearing removes reasoning from earlier turns. `max_tokens` caps each request, and a task budget paces a whole agent loop. Of the five, `max_tokens` alone is a hard limit on thinking and text together; the task budget is a target, not a cap.